**Can an image from an MCP tool be passed to Claude, whatever its format?**

Images can be passed on, but only in formats that Anthropic's Messages API accepts: `image/jpeg`, `image/png`, `image/gif` or `image/webp`. The Python "Build an MCP client" tutorial checks the MIME type of each MCP `ImageContent` block and converts accepted ones to a base64 image block:

```python
SUPPORTED_IMAGE_TYPES = {"image/jpeg", "image/png", "image/gif", "image/webp"}

if isinstance(block, ImageContent) and block.mime_type in SUPPORTED_IMAGE_TYPES:
    content.append(
        {
            "type": "image",
            "source": {"type": "base64", "media_type": block.mime_type, "data": block.data},
        }
    )
```

In this snippet, `block` is one item of the tool result's `content`, the `content` list collects blocks for Claude, and `ImageContent` comes from `mcp_types`. The tutorial replaces an image of any other type with a placeholder text block.